# Worked example: a Windows Zoom Video SDK app with captions and chat

A developer is building a C++ app on the Zoom Video SDK for Windows that shows participants' video, displays live captions and chat, and processes each speaker's audio. She starts from `skills/video-sdk/windows/references/delegate-methods.md` in the Zoom plugin (`partner-built/zoom-plugin` in anthropics/knowledge-work-plugins). She copies its template, `class MyDelegate : public IZoomVideoSDKDelegate`, where each callback carries `override`, and fills in the ones she needs.

For video, she subscribes in `onUserVideoStatusChanged` and not in `onUserJoin`, as the template directs. She logs failed subscriptions from `onVideoCanvasSubscribeFail`, which passes a `ZoomVideoSDKSubscribeFailReason`, the user and a `void* handle`.

For audio, three callbacks offer `AudioRawData*`. `onMixedAudioRawDataReceived` mixes all participants and `onSharedAudioRawDataReceived` carries shared audio, so she picks `onOneWayAudioRawDataReceived`, which delivers one user's audio along with that user.

```cpp
void onOneWayAudioRawDataReceived(AudioRawData* data,
                                  IZoomVideoSDKUser* user) override {}
void onLiveTranscriptionMsgInfoReceived(ILiveTranscriptionMessageInfo* info) override {}
void onOriginalLanguageMsgReceived(ILiveTranscriptionMessageInfo* info) override {}
void onLiveTranscriptionMsgError(ILiveTranscriptionLanguage* spokenLanguage,
                                 ILiveTranscriptionLanguage* transcriptLanguage) override {}
```

Captions come from the transcription and original language callbacks above. She also watches `onLiveTranscriptionStatus` for status changes and `onSpokenLanguageChanged` for a new spoken language.

Her chat panel updates from `onChatNewMessageNotify`, `onChatMsgDeleteNotification` and `onChatPrivilegeChanged`. The app does not use the command channel, so `onCommandReceived(IZoomVideoSDKUser* sender, const zchar_t* strCmd)` and `onCommandChannelConnectResult(bool isSuccess)` stay as empty bodies, like the other callbacks she has no use for.